**Reading the status code of a fallback credit error**

When one Claude model refuses a request, an application can send that request to another model. Fallback credit, a Claude Platform beta enabled with the `fallback-credit-2026-07-01` header, lets the retry go ahead without paying to cache the conversation twice. The refusal can carry a credit token, and the retry presents that token for redemption. Token errors all begin with `fallback_credit_token:`, and their HTTP status separates two situations.

A 400 `invalid_request_error` points at the retry itself. Origin is one cause, because a token is tied to the place where the refusal occurred. Another workspace, another organization and another platform each produce their own message:

```text
fallback_credit_token: does not belong to this workspace
fallback_credit_token: does not belong to this organization
fallback_credit_token: was issued on a different platform
```

On Amazon Bedrock and Claude Models on Google Cloud (Google managed), the second message ends with `this account`.

Format is a further cause. A token sent as an object on a request without the `fallback-credit-2026-07-01` beta returns `fallback_credit_token: Input should be a valid string`. Adding the beta fixes it, and so does sending the token as a string.

A 529 `overloaded_error` calls for different handling:

```text
fallback_credit_token: redemption temporarily unavailable
```

This message says that the token can't be checked right now. Nothing in the request should change: the identical request goes out again, with the identical token, inside the token's 5 minutes. Developers who call the API through the SDK get this repetition without writing it, since the SDK retries the 529 status for them.